**`claude -p` and Agent SDK starting mode before v2.1.302**

`claude -p` and Agent SDK runs behaved differently before Claude Code v2.1.302: they could start in auto mode, the permission mode where a classifier model reviews actions, if they didn't fetch feature flags. Running on a third-party provider was one such case, and using `DISABLE_TELEMETRY` was another. In v2.1.302 or later, these runs start in Manual mode (`default`) when no permission mode is set.